**The `slch_` channel ID in the Claude Tag API**

An ID that starts with `slch_` identifies a Slack channel inside the Claude Tag API, which is in beta for Claude Enterprise organizations. It arrives in the `id` field of the response to the setup request, `POST /v1/organizations/claude_tag/slack_channels`. Save it, because later requests that read or change the channel put it in the path, as in `/slack_channels/{id}`. Repeating the setup request is safe: for a channel that is already set up, it applies the settings you sent and returns the same channel.